**What a client executes itself, and what it only approves**

Approving a call and executing a call are separate jobs in a Python client for Claude Managed Agents with async tools, the mode where the agent keeps working while calls run. Approval can be needed for `agent.tool_use`, `agent.mcp_tool_use` or `agent.custom_tool_use` events. Execution in the client's event loop is limited to `agent.custom_tool_use`, so a permitted MCP call starts no thread there. Denied calls are left alone. When a custom call has a permission the client doesn't recognize, it fails loudly and runs nothing. The field behind these choices is `evaluated_permission`, with values `ask`, `allow` and `deny`.

```python
if event.type == "agent.custom_tool_use" and event.evaluated_permission not in ("ask", "allow", "deny"):
    raise RuntimeError(f"Not running {event.id}: its permission is {event.evaluated_permission}")
```